# Shop Pay in Claude Duet: an overview

Shop Pay is Shopify's wallet. A person who connects it to Claude Duet gives Claude Duet a way to pay for purchases, provided the person approves each one.

**Where it is offered.** Claude Duet is a research preview for Pro and Max plans in the US, and it is the only place where Shop Pay can be used. For now, Claude, Cowork and Claude Code don't offer it. Someone on a different plan, or outside the US, falls outside the current availability.

**Approval before payment.** Claude Duet is designed to ask before every purchase. A connected wallet is therefore no standing permission to spend: each order comes back to the user for a decision.

**The one-time card.** When an approved purchase goes through, the payment is made with a one-time card. That card works for the single purchase it was created for, and its scope is the amount the user approved.

**What Claude Duet can see.** Once Shop Pay is connected, Claude Duet has a limited view of the saved payment methods:

- the card type
- the last four digits of the card or bank account
- the nickname
- the expiration date

Shipping addresses are visible to it as well. The full credit card number, also called the PAN, is not given to Claude, and neither is the full bank account number.